Compiling the C++ bot that joins a Zoom Video SDK session on Linux takes three commands in the Zoom plugin's session-join example, part of Anthropic's knowledge-work-plugins repository:

```bash
mkdir build && cd build
cmake ..
make
```

The output lands in `bin` rather than `build`, because the example's CMakeLists.txt sets `RUNTIME_OUTPUT_DIRECTORY ${CMAKE_SOURCE_DIR}/bin`. Its CMake project is declared as `project(ZoomVideoSDKBot VERSION 1.0.0 LANGUAGES CXX)` and the executable takes the project's name, so the program launched from `bin` is `ZoomVideoSDKBot`.